Every request entering a recipe-sharing site's Rust server passes through middleware that decodes the JSON and hands route handlers a tidy value. For the new route that receives notifications about the site's Claude agent, the developer plans to turn that value back into text and check its authenticity afterwards.

The plan feeds the check the wrong input. Managed Agents webhooks are verified with a beta method in the Rust SDK, and its `body` argument must be the raw request body of the delivery, as the server received it.

```rust
// `body` is the raw request body, not a decoded and rebuilt copy
let event = client.beta().webhooks().verify(&body, &headers)?;
```

So this route should keep the raw body and skip the decoding middleware. Nothing is lost by that: `verify` checks the signature and timestamp and then returns the parsed event itself.